**Q: My Claude Agent SDK subagent lists only Read, Grep and Glob, so it can never write a file, right? It has `memory` turned on, if that matters.**

It does matter. Normally, listing tools in a subagent's `tools` field gives the subagent those tools. Enabling `memory` is the exception: a subagent with `memory` enabled also receives Read, Write, and Edit on top of whatever you listed.

So a definition with `["Read", "Grep", "Glob"]` and `memory` enabled ends up with Write and Edit as well, and you shouldn't treat it as read-only. For a subagent in the Claude Agent SDK that must be limited to the three tools you named, check both settings: list the read-only tools and leave `memory` off.